Claude Fable 5 and Claude Mythos 5 are older versions of their model lines, identified on the Claude API as `claude-fable-5` and `claude-mythos-5`. Neither ID carries a minor version suffix. Both models are still served, but the model to prefer when starting new work is Claude Fable 5.2, with the ID `claude-fable-5-2`.